Section, an AI workforce transformation company with a 25-person team, was spending about $20K per year on AI accounts when Anthropic's case study was written. That sum covered Claude along with its other AI accounts. With half the team already getting a 10% productivity gain, Section estimated that it was saving $150-200K a year, which it equated to 1-2 headcount.